**As far as I know, the Messages API makes you resend the whole history on every turn. My agent loop's requests are getting huge. Is that unavoidable?**

Not anymore. Message threads, launched in beta on November 2, 2026, have the Messages API keep the conversation on the server. Each later request then sends only the new messages. Long conversations and agent loops like yours get smaller requests and a lower time to first token, meaning a shorter wait before output begins.

The beta header for message threads is:

```
message-threads-2026-08-12
```

Threads are short-lived, expiring 5 minutes after their last request, so check how long your loop pauses between calls.